**New to the Telegram plugin for Claude Code. How do I see who currently has access, and which settings can I tweak from a command?**

Run `/telegram:access` with no arguments in your Claude Code session. It prints the current state: the policy for direct messages, the allowlist, any pending pairings, and the groups you have enabled.

To change a setting, use `/telegram:access set <key> <value>`. It accepts five config keys: `ackReaction` (the emoji reaction on receipt), `replyToMode` (threading of split replies), `textChunkLimit` (the split threshold), `chunkMode` (the split strategy) and `mentionPatterns` (regexes that count as a mention). For example:

```
/telegram:access set ackReaction 👀
```